**Consistent call prep across a sales team**

Managers who want to read every rep's prep sheet in the same way, and teams that want all reps equally prepared, can get there through one shared skill in Claude Cowork. The skill holds the discovery framework, the objection playbook and the sheet format that were added during customization. What gets passed to teammates is the customized version of /call-prep from the Sales plugin.